**Claude 3 Haiku or Claude 3 Sonnet for high-throughput work?**

*Q: Among the Claude 3 models, Haiku was the recommended pick for high-volume jobs like sales forecasting, right?*

Not according to the evaluation set in the Claude Cookbook's Retrieval Augmented Generation guide (July 2, 2024). Its reference answer named Claude 3 Sonnet as the model with the best balance of intelligence and speed for high-throughput tasks, giving sales forecasting and targeted marketing as examples. The guide's recorded run produced the same mix-up: one generated answer argued for Claude 3 Haiku, and the judge model, Claude 3.5 Sonnet, marked it incorrect for contradicting the reference. This comparison was written for the Claude 3 models, so it applies to that generation only.